A marketing copywriter named Tom wants to try out prompts for product descriptions in his company's Claude Console account. His manager is happy to let him experiment but sees no reason for him to look at secret keys or spending.

Tom fits the User role, one of the six roles in the Claude Console. A person with the User role can only use the playground, and can also view MCP tunnels. The role cannot view API keys, usage logs, or billing details. If Tom later reports that he can't find the API keys or the usage logs, the Console is working as intended, since those are outside what a User sees. An Admin, who manages users and role assignments, is the person who gives Tom this role or changes it later.